**Subscriptions and Occurrences in the MCP Inspector's Events tab**

**Subscriptions**, on the Events tab of the MCP Inspector web client, gives each subscription a card with its mode, state and current cursor, plus tallies of events, gaps, errors, reconnects, duplicates and invalid payloads. **Stop**, **Resume** and **Remove** control the subscription, and **Filter Log** limits the log to it. **Occurrences** is that log, ordered newest first. Payloads appear as inert JSON text with a badge for payload-schema validation, and gap, error, reconnect and termination markers are interleaved. The tab needs a modern-era server declaring `io.modelcontextprotocol/events`.